**No pictures, though nothing was switched off**

A consultant who supports two client organizations gets a ticket from each. At the first, Claude never produces a diagram in chat. At the second, developers on Linux get no plots in their coding sessions. Neither client has listed anything in `disabledBuiltinTools`.

Both manage Claude Desktop on third-party (3P) from the Enterprise Admin Console, where the organization's data terms affect these features. If the organization is HIPAA-ready, Claude doesn't draw in conversations, so the charts, diagrams, and question forms normally available in version 19.9903.0 or later don't appear. If the organization has zero data retention, Claude Code's own chart tool is off. That tool otherwise works in version 19.28495.1 or later in Code sessions on macOS or Linux, including over SSH.

The consultant's next step is to check whether the first client is HIPAA-ready and whether the second has zero data retention.